**Q: The AI tool we're assessing with claude-for-legal is only used internally and never touches customers. Can't we skip the regulatory classification?**

A: The `aia-generation` skill in the AI Governance plugin of Anthropic's claude-for-legal repository warns against that assumption. Its regulatory classification step says: "Don't assume internal-only systems are out of scope". The reason it gives is that most regimes treat employee data as personal data and treat employee monitoring as consequential. The skill says "most" rather than all, and it adds that the specific rule should be verified. Claude therefore checks the rule in the relevant regime instead of dismissing a system because it is used only inside the company.